**Code review: values file and teardown script for `cma-sandboxes`**

This change deploys version 0.1.2 of the `cma-sandboxes` Helm chart, which runs a sandbox pod for each Claude Managed Agents (beta) session, on a new GKE Standard cluster with default DNS.

```yaml
# cma-values.yaml
platform: gke
egress:
  clusterCIDRs:
    - 203.0.113.10/32
```

```bash
# teardown.sh
helm uninstall cma --namespace cma
```

**Blocking: a required setting is absent.** The install fails unless `platform`, `egress.clusterCIDRs` and `egress.cmaServer.public` are set. Add `cmaServer` under `egress` with `public: true`, because the Claude API has a public address. The other two look right: `gke` is valid alongside `eks` and `generic`, and the CIDR names the Kubernetes API endpoint, an address sandboxes must not reach beyond the private ranges that the chart blocks already. The install guide in `anthropics/anthropic-cli` explains when `egress.clusterIsPrivate: true` replaces the list.

**Blocking: no `gke` setting.** New Standard clusters default to kube-dns with NodeLocal DNSCache. Helm would report success without the setting, but sandboxes couldn't resolve hostnames. Add `gke: {dns: nodeLocalCache, kubeDnsUpstreamIP: <address>}` at the top level, taking the address from `kubectl -n kube-system get svc kube-dns-upstream -o jsonpath='{.spec.clusterIP}'`. To confirm that the cache runs, look for `node-local-dns` pods in `kubectl -n kube-system get pods`.

**Blocking: unsafe teardown.** Run alone, `helm uninstall` deletes the network policies while the sessions' sandboxes keep running without them. Stop the chart's dispatcher (the component that creates session pods) and delete the sandboxes first, in the order given in the install guide's Removal steps.

**Suggestion: add the install command**, followed by the guide's preflight check:

```bash
helm install cma \
  oci://us-docker.pkg.dev/anthropic-public-registry/sandboxes/charts/cma-sandboxes \
  --version 0.1.2 --namespace cma -f cma-values.yaml --wait
```